**We'd like every team lead to self-serve a workspace for each new project on Claude Platform. Is that possible, or does it all funnel through someone?**

It funnels through organization admins, the only people who can create Claude Platform workspaces. A team lead who holds the organization user or developer role has to ask an admin.

The admin's part is short. In the Claude Console, they open the Workspaces page at `platform.claude.com/settings/workspaces` and click **Create workspace**, which leads to `platform.claude.com/settings/workspaces/new`. There they enter a workspace name, select a color for visual identification, and click **Create workspace** once more to finalize. Collecting the name and color in the request saves a round trip. Organization users and developers must then be added to the new workspace by an admin.